A library's book-recommendation agent checks the catalog, the holds queue and the branch hours with tools. It runs on Claude Sonnet 5.5, and its request carries this setting:

```json
{"thinking": {"type": "between_tools"}}
```

After the developer points a test build at `claude-opus-5-6`, the call fails. Claude Opus 5.6 rejects the `between_tools` thinking type, so Messages API code moving from Claude Sonnet 5.5 has to remove it. The fix is to omit `thinking` or to change the type, and adaptive thinking is on either way:

```json
{"thinking": {"type": "adaptive"}}
```

One more item belongs on the list for this move. Claude Opus 5.6 has a data retention requirement, and a request that doesn't meet it can also return a 400 error. The developer should confirm it is met before treating the thinking fix as the whole migration.